An expired file in the Claude Files API can't be used in a message: a Claude API message that references it fails. In the Anthropic C# SDK, a file gets its expiry from `ExpiresInSeconds` at upload, and a message references the file through a `FileDocumentSource` with its `FileID`. After the expiry time has passed, a `client.Messages.Create` call that contains that reference doesn't succeed.